The `simple-icons` npm package supplies logos for the funding-digest skill in the partner-built S&P Global plugin (anthropics/financial-services), and the skill puts its coverage at about 43% of typical deal flow companies. The remaining companies get an initial-based fallback generated with `sharp`, kept in a consistent icon style without mixing random approaches. Should `simple-icons` or `sharp` fail to install, the skill switches to pptxgenjs shape-based initials, a gray ellipse with a white text overlay, which need no external dependencies.